# Questions and answers: building student materials in `lesson.json`

The `k12-lesson-plan-creation` skill in anthropics/k12-teacher-skills stores a lesson's content as typed blocks in `lesson.json`. These answers concern the materials that students handle.

**How is a word grid for young readers made?**
A table with `display: "large"` shows its cells in big centered type for students to point to and read. More generally, a `table` or `data_table` with `headers` is for real tabular data, such as misconceptions, scaffolds or a data set to analyze, and a `table` with no `headers` is for term/definition pairs or label/value rows.

**Will the writing space have lines?**
In grades K-5, an `answer_box` draws ruled handwriting lines unless the subject is math, which defaults to open space. Setting `ruled: true` produces lines at any grade for answers in composed sentences. Setting `ruled: false` produces open space for drawing or model-sketching.

**Where does a reading excerpt go?**
A primary or secondary source excerpt goes in a `source_card`, with its title, author and date alongside the text.

**What stops a task from splitting across pages?**
A `group` block binds the prompt, stimulus, supports and answer box so that a page break never falls between them.

**What about cards to cut out, or a poster?**
Their value depends on form, such as exact card dimensions or poster-scale type, while the `lesson.json` pipeline is reserved for pages that a student or teacher reads or writes on. When the skill produces Word documents, such an artifact is its own file in the format that serves it best, for instance a print-ready PDF. On the canvas, it is another artboard. Content it shares with other pages is drawn from the `shared` registry to prevent drift, and the lesson's Materials names the file.